**How the Frontify listing describes the plugin**

The Frontify listing in the Claude marketplace closes its description of the plugin with one summary line: "A faster, more governed way to create and manage your brand content." This wording is the listing's own claim about the plugin. It follows the listing's account of searching brand guidelines, assets and templates, generating creative from approved templates, organizing uploaded files and routing assets through review workflows.